# Reference card: fields of a browser use call and its result

With `browser_toolset_20260801` in the `tools` array of a Messages API request, a supported model such as `claude-opus-5-6` sends calls to member tools (individual browser operations), and your application answers each one.

| Call (`tool_use`) | Meaning |
|---|---|
| `id` | Identifier that the result must match |
| `name` | The member, such as `navigate` or `screenshot` |
| `toolset_name` | `"browser"` |
| `input` | Only the parameters of that member |

An `action` field is absent from browser member calls. The member's name alone states which browser operation is wanted.

| Result (`tool_result`) | Meaning |
|---|---|
| `tool_use_id` | The `id` of the call being answered |
| `toolset_name` | Echoed from the call, so `"browser"` |
| `content` | A string, or a list of content blocks |

All results for a turn travel in a new `user` message, one for each call.

The form of `content` depends on the member. A short acknowledgment can be a string. Navigation and tab-management results from a real executor also carry a `browser_state` block describing the tabs. `screenshot` is answered with an image and not with text: capture the viewport and return a list containing an image block.

```json
{
  "type": "tool_result",
  "tool_use_id": "toolu_01NRLabsLyVHZPKxbKvkfSMn",
  "toolset_name": "browser",
  "content": [
    {
      "type": "image",
      "source": {
        "type": "base64",
        "media_type": "image/png",
        "data": "iVBORw0KGgoAAAANSUhEUgAAAAEAAAABCAYAAAAfFcSJAAAADUlEQVR42mNkYPhfDwAChwGA60e6kgAAAABJRU5ErkJggg=="
      }
    }
  ]
}
```

The `data` value here is placeholder image data; a working executor supplies the captured PNG.